Lab technicians sit beside a data-analysis assistant and steer it as it processes instrument readings. The developer wants Claude Fable 5.2 as talkative as possible, while an overnight batch version of the same agent has no audience.

For the attended version, two measures can be combined. One is system prompt text that asks the model to say in a line what it's about to do, give brief updates, and close with a recap that stands on its own. That text is intended for cases where a human is directly in the loop. The other is a harness reminder: after several tool-calling steps with nothing to read, append a turn-scoped system message (`clear_at: "next_user_message"`, beta, `mid-conversation-system-clear-at-2026-08-21` header), where the platform supports mid-conversation system messages.

Using both increases interactive updates. Claude Fable 5.2 will still run several tool calls between updates, so the technicians should expect pauses.